A `uprof_` ID identifies a Claude Platform user profile, the record you create for each end customer, and you store it when the profile is created. With that ID and credentials for the organization that created the profile (the same credentials used to create it), you can do three things. You can see whether Anthropic has restricted or banned the profile, update it when the end customer's details change, and delete it when they leave or ask you to erase their data.